Suppose an application reorders its tool list between two Claude Messages API turns and `usage.cache_read_input_tokens` drops to zero. If the second request passed the first response's `id` as `previous_message_id`, cache diagnostics labels the difference in `cache_miss_reason` with the `type` `tools_changed`. The same logic covers a different model (`model_changed`), a different system prompt (`system_changed`) and altered history (`messages_changed`). Low or zero cache reads plus one of these `*_changed` types means the request itself changed, and the remedy is to correct whatever the `type` names.